**Reasoning across a model switch: old thinking and new thinking in Claude fallback**

Fallback moves a refused Claude request to a second model, and that raises two separate matters: what happens to the thinking already in the conversation, and whether the second model thinks at all.

*Old thinking.* Earlier reasoning travels in `thinking` and `redacted_thinking` blocks. A permitted fallback model can never read the blocks of the model that declined, so its answer is formed without them. Unreadable blocks are harmless to send, because the Claude API discards them with no error and no charge. Who manages them depends on the retry. Server-side and client-side fallback handle them for you. In your own retry with a credit token, which redeems fallback credit, the blocks must go unchanged, since removing them fails the token's match. In your own retry without a token, you may keep or remove them.

Keeping them is right when the destination can read them. Claude Haiku 5.5 shows the case. Its refusals bring no fallback credit, so the retry has no token, may go to any model, and pays the full price of writing that model's cache. Some models read Haiku 5.5's blocks, and for those the blocks should stay.

*New thinking.* Claude Opus 4.8 runs without thinking when the request has no `thinking` field. To have it think, send:

```json
{"thinking": {"type": "adaptive"}}
```

Timing matters when a credit is involved. Suppose a Claude Opus 5 request omits the field and is refused. Adding the field only on the retry to Claude Opus 4.8 fails the credit token's match, so the setting has to be on the first request as well.